# Decision guide: extending a working Claude Agent SDK agent

The Claude Agent SDK, available for Python and TypeScript, embeds Claude Code's agent loop in your own application. In that loop Claude evaluates a prompt, requests tool calls, receives the results, and repeats until it answers without calling a tool. Once a basic agent runs, the next feature to adopt depends on what you are building.

**People will watch the agent work in an interface.** Enable streaming. It lets an interactive UI show live text and tool calls while the loop is still running.

**The agent should not be free to do everything.** Two features apply, and they are used together. Permissions lock down which tools the agent has access to. Hooks, which are callbacks that fire at specific points in the loop, let your code audit, block, or transform a tool call before it executes.

**Tasks run long or cost a lot.** Hand isolated pieces of work to subagents, so that the main agent's context stays lean.

| Your situation | Feature to reach for |
| :- | :- |
| Interactive UI | Streaming |
| Tool access must be restricted | Permissions |
| Individual calls must be logged, stopped, or rewritten | Hooks |
| Long or expensive job with separable parts | Subagents |

These situations can overlap in one product. A chat-style coding assistant that edits files and takes on large refactors matches all four rows: it streams progress to the screen, limits its tools through permissions, checks calls with hooks, and offloads self-contained work to subagents.